System description is the first numbered part of the default AI impact assessment template in the aia-generation skill (ai-governance-legal plugin, anthropics/claude-for-legal). It has five fields, and the first asks for plain English instead of marketing language:

```markdown
**What it does:** [plain English — not marketing]
**Model / vendor:** [who's providing the AI]
**Deployment mode:** [Assistive / Augmentative / Automated]
**Output type:** [text / score / classification / recommendation / action]
**Status:** [Not started / Pilot / Production]
```